Claude Fable 5.2 and Claude Mythos 5.2 are the only advisors that a Claude Fable 5.2 executor accepts with the advisor tool, which is in beta. The executor is the model handling the request, and the advisor is the model it consults. Both permitted advisors return their advice encrypted, in an `advisor_redacted_result` block, so the client can't read the text. A Claude Opus 4.8 executor could pair with an advisor that returned plaintext, such as Claude Opus 4.8 itself. Code built on reading that plaintext has to drop the dependency during migration.